Seven adapters, one per hosting option, clutter the repository of a camera rental chatbot sold to independent shops. The developer wants a single way to feed gear manuals to Claude and get attributed answers, wherever a shop connects.

Sending `search_result` content blocks through the Messages API is the common route. It is available with all models on all seven listed platforms: the Claude API, Claude Platform on AWS, Amazon Bedrock, Amazon Bedrock (bedrock-runtime), Microsoft Foundry, and both the Anthropic managed and Google managed versions of Claude Models on Google Cloud. Managed Agents is listed on only three of them.

```json
{
  "type": "search_result",
  "source": "manuals/tripod-t2",
  "title": "Tripod T2 Manual",
  "content": [{ "type": "text", "text": "Release the leg locks before extending." }],
  "citations": { "enabled": true }
}
```

The block goes in a user message or a tool result. Citations must be enabled explicitly, and on all search results in the request or none.